Some requests from Claude Code may need to go straight to their host even though a proxy is configured. List those hosts in one environment variable, choosing whichever separator you prefer. With commas it reads `export NO_PROXY="localhost,192.168.1.1,example.com,.example.com"`, and with spaces it reads `export NO_PROXY="localhost 192.168.1.1 example.com .example.com"`. To take the proxy out of the path for all requests, use `export NO_PROXY="*"`. The variable behind all three forms is `NO_PROXY`.